Austin Ray, a Staff Software Engineer at Ramp, described how he and CTO Rahul Sengottuvelu respond when someone suddenly becomes a top AI spender in a certain month, way above what they normally spend. In Anthropic's "Office Hours with Boris Cherny" interview, he said they reach out and ask what the person is working on. If the work is platformizable, they work together to expand its impact and get costs down later. If the spending is a mistake, they help the person fix it.